The macOS Meeting SDK environment variables reference in the Zoom plugin, a Claude plugin in Anthropic's knowledge-work-plugins repository, ends with two notes. The first reads "Keep signing on backend." The second reads "For desktop distribution, keep runtime token handling outside checked-in configs." The backend note fits the reference's description of `ZOOM_SDK_SECRET` as a server-side signing secret, while the token note applies specifically to distributing the desktop app.